Staff engineer Kofi reviews pull requests across a media company and keeps leaving the same comments about naming and test quality on code written with Claude Code. He searched the administrator settings for a switch that sets house style and found keys for blocking commands and restricting logins.

Style guidance goes in a managed CLAUDE.md, the markdown instruction file that an organization deploys for all users on a machine. Three kinds of content belong there: code style and quality guidelines, data handling and compliance reminders, and behavioral instructions for Claude. Kofi can write his naming and testing expectations in plain text and have IT deploy the file.

The file influences what Claude does without enforcing it. Anything that must be blocked outright needs managed settings, such as `permissions.deny`, which the client enforces.